**Q: If the agent ignores my request for a status update, I plan to resend it until it answers. More reminders can't hurt, right?**

**A:** They can, so set a limit. When a turn stays quiet, give up after two or three reminders. The specific risk is on Claude Sonnet 5.5, which can interpret frequent text arriving after tool results as a prompt injection. These reminders are turn-scoped system messages on the Claude API (beta, marked `"clear_at": "next_user_message"`), and they sit right after tool results. A counter enforces the cap in Python:

```python
MAX_REMINDERS = 3
may_remind = quiet_steps >= QUIET_LIMIT and reminders < MAX_REMINDERS
```

Here `quiet_steps` counts silent steps, `QUIET_LIMIT` is the threshold, and `reminders` counts requests sent. Reset `reminders` to 0 whenever Claude does speak.